**Connectors in Claude for M365**

A connector links an external tool to Claude in the Claude for M365 add-ins: Claude for Excel, PowerPoint, Word, and Outlook. Its purpose is to give Claude context beyond what is in the file or email you have open. With direct Claude account sign-in, connectors are enabled in your Claude settings. With a third-party platform such as Google Cloud Vertex AI or an LLM gateway, they are the MCP servers that your admin configures.